Claude Desktop's SSH settings keys, `sshConfigs`, `sshHostAllowlist`, and `disableDesktopLocalSessions`, belong in Claude Code's managed settings on each user's computer when users sign in with a Claude account. If one of them didn't apply, first check where it was put. For example, when a computer's Claude Code mobile device management (MDM) policy sets any policy key, Desktop by default ignores SSH keys in the managed settings file. For a managed settings file, also confirm that it's valid JSON and that each user's account can read it.